**Which Claude Code plugins run straight from their own folder?**

Some plugins never get copied into the `cache/` folder under Claude Code's plugins root, because Claude Code loads their directory right where it sits on your machine. Two kinds that behave this way are directories given with the `--plugin-dir` flag and skills-directory plugins. When the plugin arrives packed, as a `--plugin-url` archive or a `--plugin-dir` `.zip`, Claude Code unpacks it into a temp directory for the session before loading.